Every Monday, a real estate analytics service asks one agent to summarize several hundred new property listings, and the agent starts a helper for each listing. The helpers working at the same moment routinely number over a hundred, yet the servers were provisioned back when the product handled a few chats.

This pattern is dynamic workflows, a beta feature of self-hosted Claude Managed Agents: an agent writes a script that starts many agents and combines their results. Under the default `scheduler.max_concurrent_turns`, one server runs at most 128 workflow agents concurrently, besides 128 other turns. Runs that frequently come close to that ceiling call for 4 vCPUs and 8 GiB of memory on every server. A deployment that uses the Files API adds 1 GiB, for 9 GiB per server. Kubernetes takes these figures in the server values file; with Docker Compose, the host gets sized.